**Q: I already store JSON properties on Confluence pages. I'm guessing whiteboards, databases and comments use the same URL pattern. Is that so?**

Yes. Content properties are arbitrary JSON attached to Confluence content, and the confluence-api skill in Anthropic's claude-tag-plugins repository gives this v2 pattern for pages:

```
GET/POST /api/v2/pages/{id}/properties
GET/PUT/DELETE /api/v2/pages/{id}/properties/{propId}
```

The skill's reference says the same pattern applies under `/blogposts/`, `/comments/`, `/attachments/`, `/spaces/`, `/custom-content/`, `/whiteboards/` and `/databases/`. Comments deserve a second look: the single `/comments/` path covers both footer comments (the page-level thread at the bottom) and inline comments (anchored to highlighted text).